**Q: How long does a Claude prompt cache entry last? Can I extend it?**

The default time-to-live (TTL) is 5 minutes, which is what you get from `"cache_control": {"type": "ephemeral"}`. To set a 1-hour TTL, add `"ttl": "1h"` to the same object and leave the `type` as `ephemeral`. Here is the longer setting applied to a system prompt block with the Anthropic Python SDK:

```python
import anthropic

client = anthropic.Anthropic()
response = client.messages.create(
    model="claude-opus-5-6",
    max_tokens=16000,
    system=[{
        "type": "text",
        "text": "You are an expert on this large document...",
        "cache_control": {"type": "ephemeral", "ttl": "1h"}
    }],
    messages=[{"role": "user", "content": "Summarize the key points"}]
)
```

Removing the `ttl` key from that block returns the request to the 5-minute default.